**How often developers accept proposed file changes**

An engineering manager hears mixed opinions about Claude Code's proposed changes to files. Some developers say they approve most of them and others say they turn many down, so he wants numbers.

Two objects in the Claude API's organization Analytics API describe this. `AnalyticsToolActionCounts` holds the counts for a single Claude Code tool type, shown here with made-up values:

```json
{
  "accepted_count": 42,
  "rejected_count": 8
}
```

Here `accepted_count` is the number of tool proposals accepted, and `rejected_count` is the number of tool proposals rejected. The second object, `AnalyticsToolActions`, gives these accepted and rejected counts per tool for Claude Code file modification tools. Because the counts are kept tool by tool, he can compare the tools with one another. In the example above, 42 of 50 proposals were accepted.